Reading a CRM's schema, updating a property's definition and creating a custom property are jobs concerned with how customer relationship management (CRM) data is structured. The corresponding tool names are `read_crm_schema`, `update_property_definition` and `create_custom_property`. Claude gets all three through one Connector in the Claude marketplace on claude.com, the one for the AI-Native CRM called Day AI.